**My understanding is that a SKILL.md in claude-tag-plugins should point to API tokens through environment variables and never contain the token itself. Is that correct?**

That's correct. In anthropics/claude-tag-plugins, `SKILL.md` is the file in each plugin that holds the connection guide and core operations for a service. The contributing guidelines say it should describe how Claude should authenticate and how it should call the service's API. On credentials the wording is strict: they "must be referenced as environment variables — never hardcoded." So when you write the authentication part of a `SKILL.md`, name the environment variable that holds the credential and leave the actual value out of the file.